**Q: I figured `strict: true` is just a flag: flip it, and Claude Opus 5.6 output can never miss my schema. Anything else to do? C# SDK here.**

There's work on both sides of the call. Strict tool use suits only custom tools whose `InputSchema` fits the JSON Schema limitations. (That's the C# and Go name. It's `input_schema` in JSON and `inputSchema` in Java and PHP.) One of those limitations is that every object in the schema must set `additionalProperties: false`. Remove nonstandard schema keywords as well. On the response side, handle output that fails your schema: on Claude Opus 5.6, a rare mismatch can have the stop reason `schema_enforcement_failed`, while Amazon Bedrock returns an error instead.